**Q: Some big files got skipped when I added my Claude Science app work to Claude. What's the size cutoff?**

The general ceiling is 250 MB; anything larger stays where it is and doesn't come over from the standalone Claude Science app. A lower limit of 30 MB applies to most images, to some other files, and on the Free plan.

You have two ways forward. Some skipped files can be attached to a chat separately. And if a file falls within these limits but was still skipped for its size, run the process of adding your work again.